**W3C trace context propagation in Claude Code**

W3C trace context is the standard way for one program to tell another which trace it is part of. When its beta tracing is active, Claude Code can pass this context to the services and commands it calls. There are three kinds of recipient: model requests, MCP (Model Context Protocol) requests over `http` or `sse`, and local commands. A recipient can then add its own spans to Claude Code's trace. Whether each kind gets the context by default depends on the provider and on `ANTHROPIC_BASE_URL`.